`depth`, `pending`, `oldest_queued_at` and `workers_polling` are the four values available about the queue that self-hosted workers poll in Claude Managed Agents (beta). They arrive together in one object:

```
{type:"work_queue_stats", depth, pending, oldest_queued_at, workers_polling}
```

You get that object from `client.beta.environments.work.stats(environment_id)` in the SDK or from `ant beta:environments:work stats` in the `ant` CLI. Either route needs the API key rather than the environment key. Pick a machine other than the worker host for the check, since setting an organization-scoped key on the worker host exposes it to agent tool calls.